**Q: I added one of Anthropic's pre-built plugins to Claude and assumed it would already match how my team works. The output feels generic. Did I set it up wrong?**

No, that's expected. The skills in Anthropic's pre-built Claude plugins (packages of skills and connectors for roles like Sales or Finance) are generic templates out of the box. The step you're missing is customizing. Customizing a plugin rewrites its skills with your team's tools, standards, and reference material, so the same skills produce work that matches how your team does it. You start by selecting the plugin and choosing **Edit with Claude** from its menu.

If the real problem is that none of the pre-built plugins cover your workflow at all, build a plugin from scratch instead.